**Q: We already have a Claude skill that was made before we adopted Terraform. How do we bring it under management?**

Import it by its skill ID. The `anthropic_skill` resource of the Anthropic Terraform provider supports the `terraform import` command, in this form:

```shell
terraform import anthropic_skill.example_skill '<skill_id>'
```

Replace `anthropic_skill.example_skill` with your own resource's address and `<skill_id>` with the ID of the existing skill. When you write the resource's configuration, declare every file of the skill in a `file` block, with all files in one top-level directory and `SKILL.md` at its root. A new version contains only the files declared in the configuration.